**Worked example: cutting the cost of a claims agent on the Claude API**

The Claude Cookbook notebook "Cost Optimization on the Claude API" (published August 9, 2026) uses Anthropic's Python SDK to run an agent that decides auto insurance claims, and scores it on an eval of ten claims. The figures below come from the notebook's saved run, whose results label models by family (Opus, Sonnet, Haiku). Agent loops are nondeterministic, so a rerun may produce different numbers.

*Step 1: measure the baseline.* Opus at high effort ran "cold", meaning without prompt caching. Its single trial got 10/10 claims right at $0.2906 per task, which scales to $2,906 per 10,000 tasks.

*Step 2: turn on prompt caching.* Caching reuses tokens on later turns instead of reprocessing them. With model and effort unchanged, two trials cost $1,498 and $1,512 per 10,000 tasks. That is about $0.15 per task, roughly half the baseline, and both trials still scored 10/10.

*Step 3: lower the effort level.* Cached Opus held a perfect score in every trial at each level tested:

| Effort | Approximate cost per task | Score |
|---|---|---|
| high | $0.15 | 10/10 |
| medium | $0.137 | 10/10 |
| low | $0.121 | 10/10 |

*Step 4: change the model.* Cached Opus at low effort came to about $1,205 per 10,000 tasks. Cached Sonnet at high effort matched its 10/10 in both trials for $526 and $548, less than half as much. On this eval, moving from Opus to Sonnet saved more than the whole range of Opus effort levels did: high to low effort took off about $300 per 10,000 tasks, while the model change took off more than $650.